**Q: Am I right that the only difference between the current ratio and the quick ratio in the model-builder plugin's 3-statement-model skill is inventory?**

That's correct. The formula reference for the 3-statement-model skill in Anthropic's anthropics/financial-services repository defines both among its credit metrics:

```
Current Ratio         = Total Current Assets / Total Current Liabilities
Quick Ratio           = (Total Current Assets - Inventory) / Total Current Liabilities
```

Each ratio divides by Total Current Liabilities. The Current Ratio uses all current assets in the numerator, while the Quick Ratio removes Inventory first and subtracts nothing else. In the same file's balance sheet layout, current assets are cash, accounts receivable and inventory, and current liabilities are accounts payable and the current portion of debt.